An "exception class" reading from the round-0 diagnostic, combined with a total budget of a cell or two, changes how a Claude migration spends its eval runs. A cell here means one model tested at one effort level. Under both conditions, the defensible move is to go straight to the successor model in the same tier and test it at low effort. The choice has a known price: the search may miss the tier cost inversion, where a model one tier higher turns out cheaper, and that risk is accepted.